**Bundle Target (Claude Tag, beta)**

A Bundle Target is an object in the beta Claude Tag endpoints of the Claude API. It stands for one Bundle attached to one place, and that place is either a single Slack channel or a single Slack workspace. The set of target types is open: more types of target can be added beyond these two.